The Usage and Cost Analytics API, Claude Platform's set of usage and cost endpoints, has its credentials documented for each organization type and each platform. A developer setting it up therefore checks the entry that matches their own organization and platform. For integrations built on the legacy reports, a migration table covers the move to this API.